Daniel's Model Context Protocol (MCP) server hands out an ID for a long log-analysis job the moment it queues the database write. Now and then a client looks the ID up immediately, reaches a replica that has not caught up, and hears that the job does not exist.

His server breaks a rule of the MCP Tasks Extension, as proposed in SEP-2663 (created 2026-04-27). `CreateTaskResult` is the response that hands a `tools/call` off to asynchronous execution as a task. A server MUST NOT return it until the task is durably created, meaning until a `tasks/get` for the returned `taskId` would resolve. In eventually-consistent environments, the server MUST wait for consistency before responding.

Daniel holds the response until the lookup would succeed. SEP-2663 has Final status and records the design as accepted; authoritative requirements are in the current MCP specification.